**Long replies from Claude get broken into several Discord messages. Which settings in the Claude Code Discord plugin control the splitting?**

Three keys in the plugin's `access.json` handle it. `textChunkLimit` is the threshold at which a reply is split, and 2000 is the hard ceiling because Discord rejects messages over 2000 characters. `chunkMode` picks where the split falls: `length` cuts at the limit, while `newline` prefers paragraph boundaries. `replyToMode` sets threading on chunked replies and takes `first`, `all` or `off`. With `first`, the default, only the first chunk is threaded under the inbound message; `all` threads every chunk, and `off` sends them all standalone.

```json
{
  "replyToMode": "first",
  "textChunkLimit": 2000,
  "chunkMode": "newline"
}
```